**The privilege warning in the launch-review skill**

The launch-review skill of the product-legal plugin in Anthropic's claude-for-legal GitHub repository opens Step 6 with a privilege warning. Posting the full privileged launch review memo to a Jira or Linear ticket that is widely shared with engineering, PM and other non-legal roles may waive privilege. Its instruction is direct: "Don't paste the full memo into a broadly-shared ticket."